# Comparing three partner-reported results for Claude Opus in security testing

Anthropic's article "How our partners are putting Opus to work for cybersecurity", dated May 21, 2026, announced that several offerings built on Claude Opus were live. The partners behind them had first been shared when Claude Security launched in public beta. Three partners supplied early results, and the figures are the partners' own. They also come from different settings and measure different things.

| | Wiz | Palo Alto Networks | Accenture |
|---|---|---|---|
| Setting | Customer production | Internal testing | Its own global IT infrastructure |
| Scale | More than 150,000 production assets a week | A year's worth of penetration testing effort | 1,600 applications and 500,000+ APIs |
| Outcome | Thousands of validated high- and critical-severity findings weekly, zero false positives | Completed in under three weeks | Coverage from roughly 10% to over 80%; scan turnaround from 3–5 days to under an hour |

Of the three, only the Wiz figure was attributed to customer production. It came from Wiz Red Agent running continuous pentesting, meaning ongoing penetration testing, and Wiz validated each finding with proof of exploitability and business context from the Wiz Security Graph.

The Palo Alto Networks number concerns effort and time: the equivalent of a year of penetration testing was finished in under three weeks with Claude Opus.

Accenture's numbers concern how much of its own estate was security tested and how quickly a scan came back. The company validated its Opus-powered approach internally first, and those results underpin what its Cyber.AI platform delivers to clients.